# How to let an agent fetch a URL from a custom tool's result

This procedure applies to Claude Managed Agents, which is in beta under the header `managed-agents-2026-04-01`, when a session has async tools. Web fetch is supported there. The complication is that a link returned in a custom tool's result might not be treated as a URL that appeared in the session.

The example is an agent that calls a custom tool to search a company's release notes. The result includes a link to the full notes, and the agent needs that page to finish its task.

1. **Decide whether the fetch is needed.** The remaining steps are for a URL that the agent must fetch. Don't assume that the link qualifies merely because it was in the tool's result.
2. **Check the URL.** Confirm that it's a URL that you expect. In this example, the application could verify that the link points to the company's own release notes site.
3. **Send it in a `user.message`.** Once the check passes, put the URL in a `user.message` event to the session.

## Following the work in a trace

Sessions with async tools also support OpenTelemetry spans, which are the records of work in a trace. Two rules help when tracing this flow.

A call that the API runs has a span whose parent is the turn span in which the call runs. To locate such a call, open the turn span that was current during its run.

Turn spans follow the `running` status, one span for each period of it. If the turn in this example goes idle at `requires_action`, it has more than one turn span, and the call that you want might be under a later one.